**Do I still need to check a grant report if Claude cited every number?**

*I assumed that since Claude for Nonprofits shows sources in its /grant-reporting draft, I can just submit it. We did overspend one line, but I figured the report is where the funder finds that out.*

Both assumptions need adjusting. A draft from the /grant-reporting skill in Claude Cowork still needs three steps from you before it goes in. Compare its figures with your program records and your financial records. Go to each placeholder (a bracketed gap) and add the missing figure or write the explanation yourself. And if a budget line ran over, as yours did, or a result fell short, talk to your program officer before you submit the report.